`SessionStore` is the class that a service shell built on `anthropics/commerce-agents` subclasses to put the app's own session store behind the agent. The subclass overrides six storage methods:

```
read_state
write_state
read_messages
write_messages
delete
session_ids_for_user
```

`write_state` is a compare-and-set on the version, and expiry is left to the underlying store. Per the commerce-builder plugin's `/scaffold-commerce-agent` command, the service also copies `examples/demo_common/sessions.py` and three functions from `host.py`: `build_app`, `append_user_turn` and `stream_turn`.